**Support reply: "The Claude API says no `web_search` tool was provided, but my first request had it"**

Thanks for the details. Your first Messages API request defined two tools: web search, which is a server tool that the API runs, and `run_command`, a client tool that your own code runs. Claude called both in a single group of parallel tool calls. In that situation the API holds the server tool back so that your client tools go first, and it returns `stop_reason: "tool_use"` with a `server_tool_use` block (id `srvtoolu_...`) next to a `tool_use` block (id `toolu_...`). The search had not happened yet.

Your second request trimmed `tools` down to `run_command`. The API then had a pending search and no definition for it, which produces the 400 `invalid_request_error` containing "but no `web_search` tool was provided".

Build the second request from these parts:

1. The earlier messages.
2. The response's `content`, unedited, as an `assistant` message.
3. A user message made up only of `tool_result` blocks for the client calls.
4. The `tools` array exactly as you sent it the first time.

Two additions apply in specific cases. Return the container ID if the response includes a `container`, and repeat the same `mcp_servers` if the waiting block is `mcp_tool_use`. Do all of this for every `tool_use` response and your loop never has to work out whether a server tool is waiting.

You may meet a neighboring 400 next: "was found without a corresponding `web_search_tool_result` block". That one means text or other content followed your `tool_result` blocks. Both messages use the web search names, and other server tools show their own. If you later enable Resumable Messages (beta), follow that feature's steps for `tool_use` instead of these.